**Worked example: one trip around the AI-native lifecycle**

This example follows an imagined team that applies ideas from "The AI-native SDLC playbook," a Claude Academy course on using Claude across the software development lifecycle (SDLC). The course compares a traditional SDLC with an AI-native one at six stages and teaches what changes at each. It also shows how to pick a first play, meaning a first practice to adopt, from its dependency graph. The team here has already adopted several plays.

**Planning.** A lead wants a faster search page. She writes an intent.md, which is a short file kept in version control. It answers three questions: what is wanted, why it is wanted, and which constraints apply. In a single working session with Claude, that file becomes a requirements and design spec.

**Release.** The change is built and ready to ship, but it does not go out immediately. In the playbook, hooks hold actions such as a release until a person approves. The team's hook keeps this release waiting, an engineer gives approval, and only then does it proceed.

**Production.** Some time later, one of the team's production metrics leaves its normal range. The playbook treats that event as the origin of a new intent.md, and the new file restarts planning.

The team is now back at the first step, with a fresh statement of what is wanted, why, and under which constraints, ready for another working session with Claude.